**Session-scoped `.claude` options in Claude Code prompts**

"Yes, and allow Claude to edit files in this project's .claude folder for this session" is an option that Claude Code can offer when Claude writes to the project's `.claude/` folder. Its counterpart for `~/.claude/` reads "Yes, and allow Claude to edit files in its ~/.claude folder for this session". Both folders are protected paths. These options can appear in permission modes that prompt, such as `default` and `acceptEdits`, and the approval is scoped to the current session.